**Forum answer: "Can `auto_paging_each` run in reverse?"**

*Question.* My Ruby app lists Claude Managed Agents sessions through the beta Sessions API with `client.beta.sessions.list.auto_paging_each`. How do I make it step back one page? Would another language's SDK do that?

*Answer.* It can't, and switching languages changes nothing. SDK auto-pagination follows the `next_page` cursor until it is `null`, and it moves forward only. That holds for each of these forms:

| SDK | Iterator over all sessions |
| --- | --- |
| Ruby | `client.beta.sessions.list.auto_paging_each` |
| PHP | `$client->beta->sessions->list()->pagingEachItem()` |
| C# | `(await client.Beta.Sessions.List()).Paginate()` |
| Java | `client.beta().sessions().list().autoPager()` |
| Go | `client.Beta.Sessions.ListAutoPaging()` |
| TypeScript | `for await (const session of client.beta.sessions.list())` |
| Python | `for session in client.beta.sessions.list()` |

To go back, handle the cursor yourself. A response from `GET /v1/sessions` has a `prev_page` field. Read it and send its value as the `page` query parameter of a new request. It is `null` when you are on the first page. Sessions are the only list with this field, so don't expect it from other Claude API endpoints.

You may only want results in the opposite direction. On list endpoints that support sorting, the `order` query parameter takes `asc` or `desc`, and `limit` sets the most items per page. Pick the direction before the first request and keep it. A cursor created under `desc` is not valid under `asc`, so a change of direction means starting again without `page`.